The Benevity connector, available on paid Claude plans (Pro, Max, Ultra, Team, or Enterprise), lets Claude access Benevity's database of verified nonprofit organizations in real time. The organization profiles held in that database, which cover mission statements, program descriptions, and geographic focus, are updated regularly. Those two points describe how current the connector's data is.